Above the job table in a print shop's proofing tool sit four controls: rows per page, agent, date range and sort direction. The developer resets to the first page whenever any of them changes and would like to keep the user's place where possible.

The table comes from `GET /v1/sessions` in Claude Managed Agents (beta), where the position is an opaque `page` cursor. Between paginated requests, `limit` and most filters can change, so the rows-per-page and agent controls may keep the cursor.

Two changes return a 400 error. One is sending the cursor with an `order` different from the one it encodes. The other is changing a `created_at` filter so that it excludes the cursor's position. Flipping the sort therefore means dropping `page`, and so does a date range that leaves out the current position.